**messages.create in the Claude SDK**

`messages.create` is the Claude SDK call that sends an API request to Claude. What comes back is a structured response, which the developer's code then reads. In the Claude Platform 101 course, sending a first request with `messages.create` and reading its response is the opening skill, and the lesson "Your first API call" uses the TypeScript SDK (`@anthropic-ai/sdk`) with Node and npm.